**Our company standardized on Microsoft Foundry. Which of Claude's newer request features should I be careful with there?**

Four deserve a check. Server-side `fallbacks` are simply not supported on Microsoft Foundry, so leave them out of your Foundry requests. Task budgets are available, but in beta, enabled with the header `task-budgets-2026-03-13`.

The remaining two are unconfirmed, meaning that support on Foundry has not been verified either way. One is the thinking block-binding controls (`thinking.block_binding` and `input_transformations`). The other is cache diagnostics, the opt-in feature requested through a `diagnostics` object; its docs page does not list Foundry. Test cache diagnostics against your own Foundry deployment before building anything that relies on them.